**I'm budgeting a big offline job on the Fable and Mythos models. I assumed every 5.x version costs the same in batch mode. Right?**

The 5.2 versions are cheaper. Through the Message Batches API, Anthropic's asynchronous bulk interface to Claude, both Claude Fable 5.2 and Claude Mythos 5.2 are billed at $4 per million tokens (MTok) of input and $20 / MTok of output.

The four earlier models share a higher rate: Claude Fable 5.1, Claude Mythos 5.1, Claude Fable 5 and Claude Mythos 5 each cost $5 / MTok for batch input and $25 / MTok for batch output. Choosing Fable 5.2 over Fable 5.1 therefore saves $1 per million input tokens and $5 per million output tokens. The Mythos models have limited availability, so your organization must be verified through one of Anthropic's verification programs to use them.